**Setup for Enterprise Frontier Safeguards asks how each organization is used. One of ours runs a product for clients. Can I pick Customer use now and flip it back later to get the exemption?**

You can't reverse it yourself. Once the product's organization gets **Customer use** during Finish setup, the step after approval for Enterprise Frontier Safeguards (beta), the setting is out of your hands.

The data retention exemption, which lets organizations with Legacy zero data retention (Legacy ZDR) use supported Covered Models (models that require data retention), excludes products for people outside your company. They count as **Customer use** whether or not they're a promptable offering, where outsiders prompt the model and get open-ended responses. Choose beforehand between accepting separate terms and, if your company has no promptable offering, asking your account team or support for access.